# Worked Example: `ERR_BLOCKED_BY_CLIENT` in a Zoom Team Chat Demo

Suppose a developer opens a Zoom Team Chat demo page and the browser shows `ERR_BLOCKED_BY_CLIENT`. She turns to the Team Chat preflight runbook in the partner-built Zoom plugin, found in the anthropics/knowledge-work-plugins repository. It says that this error usually comes from an extension, an ad blocker or a privacy filter, and it tells her to validate with curl first. That matches its general rule that backend probes precede browser debugging.

She sets the base URL to her own host and port and sends the runbook's three probes:

```bash
TEAM_CHAT_BASE_URL="http://YOUR_HOST:YOUR_PORT"

curl -sS "$TEAM_CHAT_BASE_URL/team-chat/api/config"
curl -sS -i "$TEAM_CHAT_BASE_URL/team-chat/api/bot/token"
curl -sS -i "$TEAM_CHAT_BASE_URL/team-chat/api/channel/list"
```

In this example, the first response lists the required flags as configured, which is the expected result for `api/config`. The second is a JSON body with status 200. An actionable 4xx in JSON would also have met the runbook's standard for `api/bot/token`, while an HTML 404 page never would. The third response is a validation error, and that passes as well, because `api/channel/list` is expected to return either validation errors or data and not a generic 404.

All three probes meet expectations, so she goes back to the browser and applies the runbook's other two suggestions for this error. She re-tests the page in Incognito, and she temporarily disables her blockers for the host.